`BetaAnalyticsFederatedActorProvider` is a union type in the beta organization Analytics API of the Claude platform. A federated actor is one of the kinds of identity to which a row's usage can be attributed. The provider union has four members, named for AWS, Azure, GCP and OIDC, and a value of this type is one of them.

```
BetaAnalyticsFederatedActorProvider = BetaAnalyticsFederatedActorAWSProvider or BetaAnalyticsFederatedActorAzureProvider or BetaAnalyticsFederatedActorGCPProvider or BetaAnalyticsFederatedActorOIDCProvider
```